`activeForm` is an optional label on a todo in the Claude Agent SDK's Task tools, alongside the task's title, `subject`. The real-time progress example displays `activeForm` for any task whose status is `in_progress`, and uses `subject` when the task has another status or no `activeForm`. Above the list, its summary counts completed and in-progress tasks. Here `tasks` is a TypeScript `Map` of task ID to task.

```typescript
const items = [...tasks.values()];
const completed = items.filter((t) => t.status === "completed").length;
const inProgress = items.filter((t) => t.status === "in_progress").length;

console.log(`\nProgress: ${completed}/${tasks.size} completed`);
console.log(`Currently working on: ${inProgress} task(s)\n`);

for (const [id, task] of tasks) {
  const text = task.status === "in_progress" && task.activeForm ? task.activeForm : task.subject;
  console.log(`${id}. ${text}`);
}
```